**I assumed a Claude Managed Agents environment was the actual machine my agent runs on. Is that right?**

Not quite. An Environment, at `/v1/environments`, is a template. It defines the configuration used to provision containers, so it describes compute rather than being compute.

The real instance is the Container: an isolated compute instance where the agent's tools, such as bash, file operations and code, execute. A session references an environment alongside its agent ID and initial instructions, and the container is provisioned from that template. There is also a second correction to make: the agent loop itself runs in neither place. It runs on Anthropic's orchestration layer and reaches the container through tool calls.